**Idle limit plus one minute**

`sandbox.idleTimeout` (Kubernetes) and `CMA_SANDBOX_MAX_IDLE` (Docker Compose, in the running release's `.env`) are the sandbox idle limits of self-hosted Claude Managed Agents. Before you replace the sample server API key, stop your clients and any workers of your own, then wait 1 minute beyond the limit so that sandboxes save their memory store files.

| Platform | Default wait |
| --- | --- |
| Kubernetes | 6 minutes |
| Kubernetes, 0.15.0 or earlier | 31 minutes |
| Docker Compose | 2 minutes |